**Profiles in the reference Node.js bootstrap handler**

The reference Node.js handler for a Claude Desktop bootstrap server, which returns each user's configuration as JSON, defines two profiles built on one shared gateway base. Callers whose token carries the `cowork-power-user` role receive `power`, and other entitled callers receive `default`. The `200` response adds an `expiresAt` value to the chosen profile.

```js
const BASE = {
  inferenceProvider: "gateway",
  inferenceGatewayBaseUrl: "https://YOUR_GATEWAY_HOST",
  inferenceGatewayAuthScheme: "bearer",
};
const PROFILES = {
  default: { ...BASE, inferenceModels: ["claude-sonnet-5"] },
  power: {
    ...BASE,
    inferenceModels: ["claude-opus-5", "claude-sonnet-5"],
    allowedEgressHosts: ["pypi.org", "registry.npmjs.org"],
  },
};

// roles comes from the verified token's payload.roles
const profile = roles.includes("cowork-power-user")
  ? PROFILES.power
  : PROFILES.default;
return res
  .status(200)
  .json({ ...profile, expiresAt: Date.now() + 3600_000 });
```